**Reference card: Messages API model IDs, sorted by family name**

Twenty model IDs are supported by the Claude Messages API. This card groups them by family, which suits a dropdown menu or an allowlist in a configuration file.

| Family | Claude 4-series IDs | Other IDs |
| --- | --- | --- |
| Opus | `claude-opus-4-8`, `claude-opus-4-7`, `claude-opus-4-6`, `claude-opus-4-5-20251101` | `claude-opus-5-6`, `claude-opus-5-5`, `claude-opus-5` |
| Sonnet | `claude-sonnet-4-6` | `claude-sonnet-5-6`, `claude-sonnet-5-5`, `claude-sonnet-5` |
| Haiku | `claude-haiku-4-5-20251001` | `claude-haiku-5-5` |
| Fable | none | `claude-fable-5-2`, `claude-fable-5-1`, `claude-fable-5` |
| Mythos | none | `claude-mythos-5-2`, `claude-mythos-5-1`, `claude-mythos-5`, `claude-mythos-preview` |

Two of the IDs end in a date, `claude-opus-4-5-20251101` and `claude-haiku-4-5-20251001`. Copy those in full.

**Platforms.** The Messages API has stable status on seven platforms: the Claude API, Claude Platform on AWS, Amazon Bedrock, Amazon Bedrock (bedrock-runtime), Microsoft Foundry, Claude Models on Google Cloud (Anthropic managed) and Claude Models on Google Cloud (Google managed).

**A rule that depends on both model and API version.** The parameters `temperature`, `top_p` and `top_k` can get a request rejected, and the scope depends on the version in use:

- On API version `2026-10-21` and later, any one of the three produces a 400 error, whichever row of the table the model comes from.
- On earlier API versions, Claude 4.7 and later models, along with Claude Mythos Preview, can return a 400 error.

An application that lets people switch among these IDs avoids both cases by building requests that contain none of the three parameters.